A request to the Claude API such as "Summarize this long text:" followed by a document does not produce output immediately. A large amount of work comes first: the prompt is broken into smaller pieces (tokens), each token receives an embedding, and context drawn from the surrounding text is added. The summary itself is generated as a fourth and final step. Those first three steps, all performed on the input message, are Claude's preprocessing of the prompt.